**We switched off code execution for our org. Does that mean attachments in Claude for M365 never leave the laptop?**

Not quite. When your organization's Claude settings turn off "Code execution and file creation", the Claude for M365 add-in stops uploading attached files, and Claude does not run code on Anthropic's servers. The same behavior applies if the add-in can't read those settings. Content still leaves the device, though. The add-in reads the files locally and sends what Claude reads from them to the model endpoint, the service that produces Claude's responses. Attached images are sent there too. So for Claude account sign-ins, the setting removes the file upload to Anthropic, but the content Claude reads from an attachment is still transmitted.